**How does a long-running agent in Claude Managed Agents keep access to my MCP server after the first token runs out? Via the refresh token I return?**

There should be no refresh token in your response at all. With workload authorization grants (beta, available by request), Anthropic renews access by signing a new grant, the short-lived JWT that identifies the agent and its organization, and your token endpoint verifies that grant and issues another access token. Your part is to put `expires_in` in every successful token response. Anthropic needs that lifetime so that it can renew the token ahead of its expiry. So always send `expires_in`, and switch off refresh token issuance for these grants.